**Q: Aren't the visual layouts from Claude for PowerPoint just pictures dropped onto the slide? I figured any change would mean generating a whole new image.**

They are not static images. When Claude for PowerPoint converts a slide into a visual layout, it builds that layout from native PowerPoint shapes and text boxes. Every element can be moved, resized, recolored, and edited individually. If Claude turns a bullet list into four content blocks and you later want to reword one description, enlarge one block, or give it a different color, you change that single element directly in PowerPoint.